**Q: I run a small shop and want to audit my own website with the Website Auditor plugin. I assumed the free trial means I don't have to enter any payment details. Is that how it works?**

That assumption is mistaken: the trial requires a payment method. According to the plugin's Claude marketplace listing, auditing your own site needs a Website Auditor subscription, which costs $10/month. Eligible new customers get a 7-day free trial, so the trial is not offered to everyone. A payment method is required for it, but there is no charge until the trial ends. If you only want to see what a report looks like, the `get_sample_audit` tool returns a complete sample report with no API key and nothing to set up.